**My logs are full of `span.outcome_evaluation_ongoing` with nothing useful inside. Am I parsing it wrong?**

I figured each one would hold partial scores per criterion. This is a Claude Managed Agents session with an outcome.

**Answer:** Your parser is fine. That event is a heartbeat, emitted while the grader (the evaluator that checks the agent's artifact against your rubric) is running:

```json
{
  "type": "span.outcome_evaluation_ongoing",
  "id": "sevt_01ghi...",
  "outcome_id": "outc_01a...",
  "iteration": 0,
  "processed_at": "2026-03-25T14:02:10Z"
}
```

The grader's internal reasoning is opaque, so the heartbeat tells you only that grading is in progress. The `result` and `explanation` arrive later, on `span.outcome_evaluation_end`. Outcomes are a beta feature of Managed Agents.